# How Claude identifies itself to a connector's authorization server

A remote MCP server that uses OAuth lets each Claude user sign in with their own account. For that to work, Claude needs a client identity at the authorization server. The identity can come in four ways:

1. Claude registers itself through Dynamic Client Registration (DCR).
2. Claude identifies itself with a Client ID Metadata Document (CIMD).
3. Anthropic holds a client that the developer creates.
4. Each customer enters their own client when they connect.

Between the first two, the authorization server's metadata normally decides. Claude selects CIMD only when the metadata advertises both `"client_id_metadata_document_supported": true` and `"none"` in `token_endpoint_auth_methods_supported`, and otherwise falls back to DCR. The `"none"` entry is required because Claude's CIMD client authenticates as a public client at the token endpoint in that case.

CIMD has a second form. When the metadata lists `private_key_jwt`, Claude can present a different metadata document, whose URL ends in `/confidential_client`, and authenticate with a signed client assertion. On Enterprise Managed Auth exchanges, which connect an organization's users without a consent screen, Claude can do this even when `"none"` isn't listed. On other sign-ins it does so only for some servers.

The third route is the authentication type `oauth_anthropic_creds`. The developer creates an OAuth client for Claude in their authorization server and enters its client ID and secret in the developer portal. Anthropic uses those credentials only for token exchange on behalf of consenting users, and users still see the developer's standard OAuth consent screen when they connect. This differs from a machine-to-machine `client_credentials` grant, which issues a token with no user and which Claude doesn't support. Anthropic-held credentials are the consent-gated alternative to that grant.